The Linux live-streaming pattern in the video-sdk skill of the Zoom plugin for Claude consists of capturing raw audio/video, muxing or encoding it as needed, and pushing it to an RTMP/WebRTC destination. According to the skill, the pattern is meant for one situation: media captured from a session has to be relayed to an external live-streaming destination. The plugin is partner-built and sits in the anthropics/knowledge-work-plugins repository on GitHub.